**I'm new to deal work and came across the Datasite plugin for Claude. Am I right that the "virtual data room" it connects to only handles a handful of big transactions a year?**

No, the volume claimed is much larger. The Datasite listing in the Claude marketplace calls the Datasite virtual data room "the secure workspace where thousands of M&A deals are facilitated annually." M&A stands for mergers and acquisitions. Both the figure of thousands of deals per year and the description of the workspace as secure are the listing's own claims. The plugin connects Claude to your data room on Datasite so that you can manage it from Claude.